Separate "dev" and "prod" apps are advised by the Team Chat / Chatbot deployment guide of the partner-built Zoom plugin, a Claude plugin in Anthropic's knowledge-work-plugins repository. The guide places this advice under "Local Testing", next to its tip about using a tunneling tool to expose a development host over HTTPS. Its reason for keeping two apps is to avoid breaking production while iterating on the integration.